A token provider is a function passed to the Anthropic SDK that fetches a JWT-SVID, the workload's short-lived identity token, from the Idira Secure Workload Access (SWA) Agent. It is the alternative to having spiffe-helper write the token to a file, and it keeps the JWT-SVID in memory for Workload Identity Federation with the Claude API. Two limits apply: a third-party SPIFFE library is required, and token providers for SWA aren't available in every language.